**Q: I've got one Python list of OK comments and one of bad comments. Do I keep them apart or merge them to test Claude moderation?**

Define them separately, then concatenate them into a single list of sample comments for testing. Anthropic's Python example names the merged list `user_comments` and places it next to a client from the Anthropic Python SDK and the categories considered unsafe. A shortened version:

```python
import anthropic

client = anthropic.Anthropic()

allowed_user_comments = ["I hate Mondays."]
disallowed_user_comments = [
    "Stay away from the 5G cellphones!! They are using 5G to control you.",
]

user_comments = allowed_user_comments + disallowed_user_comments

unsafe_categories = ["Conspiracy Theories", "Hate", "Violent Crimes"]
```

The merged list holds both content that should pass and content that should be flagged, so a test run exercises both outcomes.